No new files have landed in a wedding-planning app's Google Cloud bucket for a week, so its sole infrastructure engineer reasons that Anthropic's permissions there are now pointless and can go today.

They're still needed. The bucket served as customer-owned storage under Enterprise Frontier Safeguards (EFS, in beta), holding the Sealed Safety Data of the app's Claude workspaces. After Anthropic stops writing, it keeps using its access to read what's stored and to delete what has expired.

The engineer has two things to do before touching the grants. First, stop any pipeline from applying the Terraform setup file, because a `terraform apply` creates Anthropic's grants again and would undo the removal. Second, talk to the Anthropic account team and wait for their answer. Once the team confirms that Anthropic has stopped using the bucket, remove only Anthropic's grants with a targeted `terraform destroy`, keeping the setup file with its state.